**We've been trying Auto for a while and have some opinions, good and bad. Where do we send them?**

Use the feedback box in Analytics. Once Auto, the model router in unified Claude, is on for your organization, open the Analytics tab for Auto model and scroll to the bottom of the page. There you'll find a box that asks "How is Auto working for your organization?"

The router is in beta for Enterprise plan organizations, and Anthropic wants to hear both what is working and what isn't. This box is different from the optional survey that admins can send to end users, whose summarized results appear under Member feedback on the same page.